Policy conflicts that used to surface weeks later in a review can appear while a spec is still being written, because Claude reads the organization's skills and treats them as constraints on the spec. A record remains in version control of which skill versions applied, which prompt was used and what spec resulted. Sign-off belongs to the product owner, who also sends each flagged concern to its named policy owner. Claude Academy's AI-native SDLC playbook gives these as the governance considerations for its requirements and design play.